Kwame teaches an evening coding class and has never hosted a database, but his students' Claude chatbot needs somewhere to keep its articles. The March 2024 Claude Cookbook tutorial on RAG with Claude and MongoDB uses a database cluster on MongoDB Atlas. Kwame registers for a free MongoDB Atlas account, or signs in if he already has one. He selects "Database" in the left-hand pane, which opens the Database Deployment page, and clicks "+Create" to make a new cluster. Once it is created and deployed, the cluster appears on that page, and its "Connect" button shows the options for connecting through various language drivers.

One step is easy to forget: the IP address of the host running Python must be whitelisted. When creating proofs of concept, Kwame can whitelist 0.0.0.0/0, which admits any IP.